An analyst at a small venture fund, Kwame, has been asked to bring a handful of young companies to the next partner meeting. He also wants some evidence of how real users received their products.

The Product Hunt plugin for Claude fits this work. According to its Claude marketplace listing, it lets users discover and research software using more than a decade of Product Hunt launch history. The listing names three activities: comparing tools using community ratings and reviews, browsing past leaderboards, and shortlisting recent startups for investment research.

Each one matches part of Kwame's task. He can shortlist recent startups as candidates, compare their tools by ratings and reviews, and browse leaderboards from earlier periods. He adds the plugin through the "Add to Claude" link at claude.com/marketplace/plugins/product-hunt.